**`invalid_scope` in Claude Platform OAuth**

`invalid_scope` comes from the pushed authorization request and token endpoints of Claude Platform OAuth (beta) in three cases:

- The scope isn't allowed for the app.
- A refresh of a billing connection included a `scope` parameter.
- `billing:attribution`, the scope for billing a customer's Claude organization, was removed from the app.

In the third case, a code exchange also uses up the authorization code.